# Questions and Answers: Who Spent What on Claude Code in Your Cloud Account

**We run Claude Code on Microsoft Foundry. How can we break costs down by developer?**
Three routes exist, and they apply equally to Amazon Bedrock and Google Cloud's Agent Platform. You can export metrics with OpenTelemetry, run a self-hosted Claude apps gateway, or send traffic through an LLM gateway.

**Where does OpenTelemetry data come from, and where does it go?**
It originates on each developer's machine, where Claude Code exports metrics, and it lands in an observability stack that your organization runs.

**What does that export contain?**
For every user it reports token counts, costs, and tool activity.

**Some teams use Bedrock and others use Foundry. Does OpenTelemetry handle both?**
Yes. The export gives the same per-user view regardless of provider.

**What is an LLM gateway in this setting?**
It is a proxy placed in front of the model provider. You route all Claude Code traffic through it, and it tracks how much each key spends.

**Is LiteLLM an Anthropic product?**
No. LiteLLM is an open-source tool that tracks spend by key, and several large enterprises reported using it as their LLM gateway for Claude Code. The project is unaffiliated with Anthropic, and it has not been audited for security.

**Is an LLM gateway the same thing as a Claude apps gateway?**
They are separate options. An LLM gateway is a proxy that tracks spend per key, while a Claude apps gateway attributes usage per user and adds per-user spend limits.